**How does the egress gateway on self-hosted Claude Managed Agents signal a blocked host, and what do I do once I decide the host is fine?**

It refuses the request with a `403` error. With the gateway on, sandboxes reach the internet only through it, and it connects only to hosts in the server's `egress.allowed_hostnames` setting.

To permit the host, add its exact public hostname to that list, since wildcards aren't allowed. Then apply the change. On Docker Compose, where the list is `CMA_EGRESS__ALLOWED_HOSTNAMES` in `.env`, run:

```bash
docker compose up -d
```

On Kubernetes, follow the steps for applying a change to the settings file. While you're editing, include every host that your agents' commands download from, or the next one will get the same `403`.